**Which scheduling tasks does the LeanData MCP cover for admins?**

The LeanData MCP, a plugin connecting Claude to LeanData Orchestration and Scheduling, lets admins run these scheduling operations through Claude:

- Check live availability
- Route and book meetings
- Reassign meetings
- Approve credit requests
- Find broken calendar connections
- Pull meeting metrics

Credit requests have a counterpart on the rep side, since reps can request a credit for a no-show through the same plugin. For calendar problems, the Claude marketplace listing suggests the prompt "List users with a broken calendar connection."